**Q: Why does the `data-consolidate` skill in Claude for Manufacturing bother checking how fresh the data is?**

Because exports can stop arriving without any signal. The custom-connector skill in Anthropic's Claude for Manufacturing plugin has a table of how connectors fail by numbered tier. For tier 7, the failure is an export that silently stops landing, with no error anywhere. The table says this is exactly why the freshness check in `data-consolidate`, another skill in the same plugin, exists. Claude is told to state this failure mode before handing over a tier 7 connector and to name who fixes it.